**An absent value in `properties`**

`properties` is the object on a variant manifest row that holds model-computed values, such as mass, volume and bounding box. The variant manifest contract in the claude-for-manufacturing plugin says what happens when one of those values is absent: the `trade-study-report` skill reports the option as unscored on that criterion and never treats the value as zero.

```yaml
properties:
  mass: { value: 0.412, uom: kg }
  volume: { value: 152.6, uom: cm3 }
  bounding_box: { x: 180, y: 96, z: 42, uom: mm }
```

Without the `mass` line, this variant would be unscored on a mass criterion.